**Design system permissions in Claude Design**

Design systems in Claude Design, which hold an organization's brand, typography, colors, and component patterns, can be created and edited by any member who has Claude Design access. The Enterprise plan adds admin controls on top of that. Enterprise admins can restrict who can publish design systems, set the organization default, and delete design systems.